**How to resume a paused turn yourself with Resumable Messages (Claude API, beta, Python SDK)**

Resumable Messages lets a long Claude response pause and finish in a later request. These steps cover the case where your application manages the resumption token, the value the API returns to mark a paused turn.

**1. Opt in on the first request.** Send the `resumption-2026-10-08` beta header, your user message, and `resumption` with the type `enabled`.

```python
import anthropic

client = anthropic.Anthropic()

with client.beta.messages.stream(
    model="claude-opus-5-6",
    max_tokens=32768,
    messages=[{"role": "user", "content": "Write a 20,000-word guide to SQL indexes."}],
    resumption={"type": "enabled"},
    betas=["resumption-2026-10-08"],
) as stream:
    response = stream.get_final_message()

print(response.stop_details)
```

**2. Read the paused response.** Finished blocks are in `content`. Unfinished items, such as an `incomplete_text` item, are in `incomplete_content`. The field `stop_details.resumption` has the type `available` and carries the token, which represents the incomplete block.

**3. Send the resuming request.** Repeat the same request, add an assistant message holding the complete blocks, and put the token in `resumption`. Leave the unfinished items out, since the API replays them on its own.

**4. Collect the continuation.** The block that was interrupted comes back whole, with the earlier output and the new output together. A `stop_reason` of `end_turn` tells you the turn has finished.

**5. Repeat if it pauses again.** A resuming request may also pause. Add the newly completed blocks, send the new token, and go through steps 3 and 4 again.